**Field guide to event types in a Claude Managed Agents stream (Python SDK)**

Every item yielded by `client.beta.sessions.events.stream(session_id=session.id)` has a `type`. This table lists the types that a basic Python loop branches on.

| `event.type` | What it reports | Fields to read |
|---|---|---|
| `agent.message` | The agent's text | `event.content`, a list of blocks |
| `agent.custom_tool_use` | A call to a custom tool | `event.name`, `event.input`, `event.evaluated_permission` |
| `agent.tool_use`, `agent.mcp_tool_use` | A tool call or MCP tool call | `event.evaluated_permission` |
| `session.status_idle` | The session went idle | `event.stop_reason.type` |
| `session.status_terminated` | The session ended | none needed to break |

**Text.** An `agent.message` holds content blocks, so check each block's type before reading it:

```python
if event.type == "agent.message":
    for block in event.content:
        if block.type == "text":
            print(block.text, end="", flush=True)
```

**Custom tools.** The name and input describe the requested call, but they do not authorize it. Whether the client runs the tool is decided by `evaluated_permission` on the same event.

**Paused calls.** When `evaluated_permission` equals `"ask"` on an `agent.tool_use` or `agent.mcp_tool_use` event, the call is on hold until the client decides. Two situations produce this value: the tool's permission policy is `always_ask`, or the policy is `auto` and no determination was made. An agent configured with `auto` therefore still needs a branch for `"ask"`.

**Status.** Leave the loop on `session.status_terminated`. On `session.status_idle`, leave only if `event.stop_reason.type != "requires_action"`. That one stop reason means the next move is the client's, so streaming continues.